**Q: Klaviyo Skills – Automations.app has an API skill. It's for reading data, not writing it, correct?**

Correct. The skill is named `klaviyo-api-readonly`, and the plugin's listing in the Claude plugin marketplace says it designs or reviews authorized read-only Klaviyo data access. You can use it either to plan such access or to check an existing design. The listing names four things the skill works with: current API revisions, minimal scopes, cursor pagination and rate limits. The plugin's overall summary likewise describes this area as "read-only API planning."